Three quarters of the token bill disappeared, approximately, when Anthropic moved 79 scripted Claude Managed Agents tasks from Claude Haiku 4.5 to Claude Haiku 5.5 in October 2026. That figure of about 75% assumes list prices and 5-minute prompt caching, and session runtime is not included. It is smaller than the drop in per-token prices between the two models, which reached up to 90%, because prompts above 100,000 tokens paid higher rates on Claude Haiku 5.5. Workload cost and per-token price are therefore separate measures.